**Can I line up connector usage per group with the group IDs I already use for spend limits?**

Yes. On the Claude API's Get Connector Usage endpoint (`GET /v1/organizations/analytics/connectors`), the `rbac_group_id` field holds a tagged RBAC group identifier in the form `rbac_group_...`, and that spelling matches the spend-limits API. You can join the two datasets on the value as it arrives.

The field is present only when the request grouped by it, so include `group_by[]=rbac_group_id` in the query. Without that grouping, rows carry no `rbac_group_id`. The same tagged id also works as a filter value, written as `filter[]=rbac_group_id:{id}`. To call the endpoint, your organization must be on a Claude Enterprise plan and your API key needs the `read:analytics` scope.